**Embedded websites in MCP Apps**

A website embedded in an MCP App, the app that a connector opens inside Claude, loads under different conditions before and after publication. While the MCP server is tested as a custom connector (added by URL), and where embedded sites are available for custom connectors, the site loads only after the tester allows it. Once the connector is published, the site loads only if the directory listing is Verified and allows the website's origin.